The film festival is over, and its developer has two hundred agent runs left from sorting submissions. She wants them gone, but the programming director will ask next year how the shortlist was built.

Deleting sessions you no longer need is part of operating Claude Managed Agents (beta), and the order of steps matters. Session history lasts only until you delete the session, and the files a session produced are deleted along with it.

1. Copy the events you want to keep to your own logs with the events API.
2. Download the files the session produced that you want to keep, such as the shortlist spreadsheet.
3. Delete the session.

A session whose status is `running` cannot be deleted, so her cleanup script should set those aside. Archiving is a different action that keeps a session's history.